It is tempting to read scores of roughly 0% across the board as proof that a task is too hard for any Claude API configuration, or to read a weak prompt's win over a strong one as a discovery. Both readings are usually wrong. More often the test item is broken, or the grader that assigns pass and fail is. Claude Platform's eval health checklist makes this point in two of its task design checks: difficulty headroom covers the near-zero results, and "inverted items as a smoke test" covers the upsets.